**Smallest script to test a new Enterprise Admin API key**

*Just got a key for our Claude Enterprise organization. What's a quick Python check that it works?*

List the members. Put the Admin API key in the `ANTHROPIC_API_KEY` environment variable, create the client with no arguments, and loop over the results:

```python
import anthropic

client = anthropic.Anthropic()

for user in client.organization.users.list(limit=20):
    print(f"{user.id}: {user.email} ({user.role})")
```

Members print newest first, each with an ID, an email address and an organization role. The key needs the `read:members` scope, or the read-only `read:org_audit` scope. Since the Python SDK fetches further pages as you iterate, `limit=20` sets the page size and the loop covers the whole organization.